**Voice agent or chat agent: which latency matters**

A caller on a phone line hears nothing until a Claude-powered voice agent starts to respond, so the product needs near-real-time latency. A person in a chat window can watch a working indicator, wants the complete result and tolerates a slightly longer wait. In the Claude Cookbook's latency notebook, the fictional Acme Insurance runs one agent built on the Claude API in both products and picks a different metric for each: time to first token (TTFT) for the phone line and time to last token (TTLT) for chat.